# Decision guide: what a null or false means in a spend limit increase request

Several fields of the Claude API's `spend_limit_increase_request` object can be empty, and each empty value calls for a different conclusion.

| What you see | What it means |
|---|---|
| `resolution` is `null` | The request is still pending. |
| `spend_limit.amount` is `null` | No numeric cap is configured at that scope. |
| `spend_summary.amount` is `null` | No limit applies for that row's `period`. |
| `spend_limit.is_enabled` is `false` | Extra usage is switched off for the organization. |
| `name` and `email_address` are null for a user in `resolved_by` | The account is unavailable or deleted. |

**Is the member uncapped?** Neither null `amount` settles that alone. A `spend_limit` (ID form `spl_...`) caps metered spend for one `scope` and one `period`, so its null describes only that scope, and the effective report shows whether a limit still applies. The `spend_summary` is a row of that report (`GET /spend_limits/effective`). Periods resolve independently, so a member with no daily limit may still have a monthly one.

**Was the limit lost when extra usage went off?** No. Only the `organization` limit can show `false` for the read-only `is_enabled`, and its `amount` is kept and applies again once extra usage is back on. Other limits always report `true`.

**Was the approver's account deleted?** Look at `deleted`, which is true only for deleted accounts. The resolver may also be a scoped Admin API key instead of a user.

**Did auto-approval handle it?** Not if `resolution` has type `decision`. That type marks an approve or deny API call, an admin's action in claude.ai, or an action by Anthropic.